**Q: Couldn't I just reset my tools with `setMessagesParams()`? That seems simpler than tracking what I added and removed.**

That won't reset them. In the Anthropic TypeScript SDK, changing `tools` through `BetaToolRunner.setMessagesParams()`, the method that updates a tool runner's conversation parameters, has three limits. It misses the prompt cache. It does not undo what `addTools()` and `removeTools()` did under the `inline-tools-2026-09-15` beta. And it works only when the runner was created with `thread: false`, the option that sends the whole history with every request instead of keeping the conversation in a message thread, which is the default.

To restore a tool you removed with `removeTools()`, pass it to `addTools()` again.